A language-tutoring app keeps notes on each learner's progress, and its admin panel shows the history of those notes. The developer copies the "Remove" and "Shelve" buttons from another screen onto each history row, then finds no SDK call to wire them to.

Those history rows are Memory Versions, which belong to Memory Stores in Claude Managed Agents (beta). A Memory Version has neither `delete` nor `archive`. In their place it offers `redact`, alongside `list` and `retrieve` for reading.

In Python and TypeScript the method is `client.beta.memory_stores.memory_versions.redact`, and in Go it is `client.Beta.MemoryStores.MemoryVersions.Redact`. She should replace both buttons with a single redact action. Memory store endpoints use the beta header `agent-memory-2026-07-22`, which the SDK sets for her. Sending it together with `managed-agents-2026-04-01` on a memory store request returns a 400.